**I usually shrink pictures down to thumbnails before sharing them. Is that a good habit when uploading to Claude?**

It works against you here. For the best results with Claude, upload images that are 1000x1000 pixels or larger, and avoid small or low-resolution images wherever you can. If you have both a 300x300 thumbnail and a larger original, send the original. There is plenty of room above the recommended size, since chat uploads accept image dimensions up to 8000x8000 pixels. Anything from 1000x1000 up to that ceiling meets the recommendation while staying within the limit.